A pointer is what you get back when you reach into a request union with the Anthropic Go SDK, and you get it only if the subproperty is present. For that reason a `nil` check comes before any mutation. A request union is a struct whose `Of`-prefixed fields are its variants; in this illustrative case, `animal` holds either `OfCat` or `OfDog`:

```go
address := animal.GetOwner().GetAddress()
if address != nil {
	address.ZipCode = 94304
}
```

The pointers come from methods on the union struct, here `GetOwner` followed by `GetAddress`.